**What `degraded_queued` means when creating a Zoom meeting**

A response of `{ accepted: true, mode: 'degraded_queued' }` tells the caller that the meeting command was accepted but deferred: the circuit breaker refused the call to Zoom, so the input was published to the topic `meeting.create.delayed` for delayed processing.

```ts
await deps.queue.publish('meeting.create.delayed', input);
return { accepted: true, mode: 'degraded_queued' };
```

That branch is only reached when no stored result exists for the idempotency key, since a cached result is returned first. This behavior comes from `createMeetingCommand`, the command-plane example in the Zoom plugin's distributed meeting reference in anthropics/knowledge-work-plugins.